**I want the MCP Inspector to make me sign in on every run. If I turn off token saving, does it forget client secrets too?**

Set `MCP_INSPECTOR_PERSIST_TOKENS` to `none`, and no, client secrets stay. The variable decides which acquired OAuth tokens the MCP Inspector persists:

| Value | Result |
| - | - |
| `all` | The default: all acquired tokens are persisted. |
| `access` | Refresh tokens are not persisted. |
| `none` | You re-authorize on every run. |

```bash
MCP_INSPECTOR_PERSIST_TOKENS=none mcp-inspector --tui
```

Client secrets fall outside this setting and are always persisted, whichever value you choose. The web client, CLI, TUI and `mcpdo` all read the variable.